Policies that can never be broken need deterministic enforcement, argues Anthropic's AI-native SDLC playbook, and it names two options: a hook that blocks the offending action, or a review pass that checks the policy again at the pull request. Written guidance alone is not enough, since it raises the likelihood that Claude follows the policy during coding without compelling any session to do so. The playbook credits such guidance with making violations rare and hooks with making them close to impossible, which is why it classes a skill as an advisory control.